`system`, along with `model` and `tools`, is set on the agent object in Claude Managed Agents. In the Python SDK these are arguments of `client.beta.agents.create`, such as `model="claude-opus-5-6"` and `system="You are a senior code reviewer."`. A session picks the values up by referencing the agent. There is one exception: passing the `agent_with_overrides` form as the session's `agent` parameter substitutes different values, and the substitution is limited to that session.